**We never show thinking summaries, so why does LiteLLM time out on long Claude requests?**

*I figured the pause during thinking only mattered to apps that display summaries. We call Claude through the LiteLLM gateway at `/chat/completions` and show only the answer.*

Displaying summaries has nothing to do with this timeout. While Claude thinks, the Claude API keeps its stream open by sending events without text, such as empty `thinking_delta` events. LiteLLM's OpenAI-format routes, `/chat/completions` among them, discard those empty events. Your client therefore doesn't see the traffic that would keep it waiting, and a long stretch of thinking can exceed its timeout.

Any one of three changes avoids it: a higher client timeout, LiteLLM's `/v1/messages` route, or `sse_keepalive_ping_interval_seconds` set to `15` under `litellm_settings` in a LiteLLM proxy's configuration file.